An Enterprise organization that needs to set up and manage the new unified Claude experience will find a Help Center article devoted to that task. If its rollout team also wants recommended security practices that span Claude Cowork and unified Claude, those are in a separate document, the guide titled "Claude Cowork and unified Claude security best practices."